Owen runs staff training at an engineering consultancy. His draft plan demonstrates everything Claude Enterprise can do in a single afternoon, and a trial audience left looking dazed. Advanced Claude Enterprise capabilities are best introduced gradually, so that teams build confidence without feeling overwhelmed.

Anthropic suggests one natural progression in four stages:

1. Core features: Projects (conversations organized by topic, client or workflow), Artifacts (documents, code, analyses and visualizations created within conversations) and Connectors.
2. Intelligence features: Enterprise Search (organization-specific answers from internal knowledge bases and documents) and Research.
3. Integrations: Claude Code and Skills (folders of instructions, scripts and resources that Claude loads for specialized tasks).
4. Automation: scheduled tasks and custom connectors.

The order is a suggestion rather than a requirement. Owen can split his afternoon into stages, beginning with the core features and leaving automation for last.